**Unfinished turns in self-hosted Claude Managed Agents sessions**

An unfinished turn exists when a session's last model call failed or came back empty. After the agent is unpaused, the next message can make the server repeat that call, and the agent can then call tools before it reads the message. A late or repeated tool result can restart a failed model call as well. Archiving the session prevents both. If you keep the session, hold back your applications and your own workers until you end those turns.